"Highest setting, to be safe" reads a comment above the Claude API call in a theater's seat-exchange assistant. It has been there since launch, and the box office now wants a smaller bill.

A cost profile built from the code records two values from that call, the model and the `effort` level, and asks one question about each: was it ever swept against an eval? A sweep means running the alternatives on the project's own test cases and comparing results. The comment suggests that this level was chosen by instinct and never measured.

The finding is noted, not acted on immediately. Effort and model choice are tradeoffs that change what the model can do, so they follow the free wins. With an eval in place, the team changes one thing at a time and keeps or reverts it, judging by cost per completed task instead of cost per token.